Before relying on instructions that Claude has written for a recurring job, read what they say. Without leaving the chat that produced them, ask Claude for a diagram in which the instructions appear written as markdown, and follow up with whatever feedback would make them better. This is the review step for a new skill, the written instructions Claude opens when a job matches.